Who should see a new automated report first? Gabriel, a customer success lead, has one ready and is torn between sending it to the whole department and picking a few people.

Adam Ward's team at Anthropic chose a few people. Ward, a field marketer, says the first tests of their weekly sales digest, built with Claude Code, ran with a handful of account executives. The team picked people it knew would be willing to spend time giving feedback and improving the report over time. Those testers helped detect errors and suggested how to expand or personalize coverage. Ward also notes that sending to a group of 10 people felt less daunting in case errors came up.

His resulting tip is to pilot with a small, committed group. Gabriel would therefore select colleagues who will actually reply with corrections, and expand later.